# Troubleshooting interview synthesis in Claude Cowork

**The findings doc is a long list instead of themes.** Give Claude a number range in the prompt. Asking for five to seven themes forces real clustering.

**Findings are paraphrased, with no sign of who said what.** Ask for verbatim quotes attributed to participant ID. That keeps the evidence in participants' own words.

**The team reads the doc and doesn't know what to research next.** Tell Claude to end on the open questions the team still needs to answer.

**The draft doesn't look or sound like your team's work.** Drop an example you like into the working folder, the folder on your machine that Claude reads from. Claude matches the example's structure and voice.

**You can't tell where to start reviewing.** Add "flag anything you're not confident about" to the prompt and check the flagged places first.

**The product team is reading outdated findings.** New interviews make a findings doc stale. Ask Claude to publish the themes as an artifact, for example with a "what shifted since last round" note at the top. The team then has one link, which you refresh by re-running your synthesis skill or scheduling it.

**A scheduled synthesis can't reach the transcripts on your computer.** Scheduled tasks are created by asking Claude or by opening Scheduled in the sidebar. A typical one runs a custom skill such as `/interview-findings` on weekdays at 6pm to pick up new transcripts, update the findings doc and note which themes moved. When the task uses a folder on your computer, keep the computer on and awake with the Claude desktop app open.